**Q: I work in fund administration and heard that Morgan Stanley did something with Claude in my area. What did they actually build?**

Morgan Stanley worked with Anthropic to create agents that trace information and investigate exceptions. Anthropic described the project in an article dated Dec 18, 2026 on its Claude enterprise announcements page, titled "Morgan Stanley works with Claude to investigate financial differences and help fund administration". Those two jobs in the title, looking into financial differences and helping fund administration, are where Claude was put to use. According to the article, the agents gave finance and fund specialists more time for work that requires their judgment.